A media company deploys an MCP tunnel for Claude Enterprise so that Claude can reach its video asset library. Outbound traffic goes through a corporate forward proxy. The setup component logs `init failed`, with status 401 after `registering certificate`.

Two causes produce this status, and the proxy comes first. The developer checks whether the forward proxy strips the `anthropic-beta` header from requests. If it does, the fix is to make it pass that header and then run setup again.

If the header gets through, the credential is the problem. Either the setup token is no longer valid, or something else was stored in its place, such as a connect token or a Developer API key. In that case the developer runs setup with a new token. On a Helm install named `mcp-tunnel`, this shows the log:

```bash
kubectl -n mcp-tunnel logs job/mcp-tunnel-setup
```